# Questions and answers: sign-in settings in the Compliance API

These answers rely on the `verified_domains` and `identity_providers` settings from GET `/v1/compliance/organizations/{organization_id}/settings`. Only API keys that are not restricted to a single organization receive them. IdP stands for identity provider, and SSO for single sign-on.

**Where do I see whether SSO is mandatory for an email domain?**
Find the `verified_domains` entry whose `domain` matches. Its `sso_claude_ai_enforced` flag applies to signing in to Claude.ai with an address on that domain, and `sso_console_enforced` applies to the Claude Console. The entry's fourth field is `idp_connection_ids`.

**Does one flag cover both products?**
No. Claude.ai and the Claude Console each have their own boolean, so check the one for the product in question.

**An IdP connection has SSO enabled but is missing from the sign-in page. Is it broken?**
Look at `shown_at_sign_in` on its `identity_providers` entry, which says whether the sign-in page lists the connection while SSO is enabled. False removes it from the page only; starting from the identity provider still works as a way to sign in.

**Why might a person be unable to sign in through a connection that works for colleagues?**
One field to check is `sso_restricted_to_scim_directory_members`. When true, sign-in with that connection is limited to people whom its SCIM directory lists as active.

**Does that limit apply to owners?**
Primary owners and parent organization owners are the exception. The restriction does not apply to them.